**Q: In my other Python services I just return an error dict when something goes wrong. I assume that works fine for MCP tools too?**

Only halfway. In version 2 of the MCP Python SDK, a tool that returns its error does send the message to Claude:

```python
return {"error": "..."}
```

However, it doesn't set `isError` to true. That field appears in every MCP tool result and is true when the tool failed, so without it your failure looks like a successful answer.

Raise a `ToolError` with the same text instead. It stops the function, sends the message and sets `isError` to true:

```python
from mcp.server.mcpserver.exceptions import ToolError

raise ToolError("...")
```